The customer-escalation skill, found in Anthropic's customer-support plugin, ends with seven best practices for escalating support issues:

1. Always quantify impact.
2. Include reproduction steps for bugs.
3. Be clear about what is needed.
4. Set and communicate a deadline.
5. Keep ownership of the customer relationship after escalating the technical issue.
6. Follow up proactively.
7. Document everything.

The skill packages escalations for engineering, product or leadership.